**Keys to handle under either migration option**

`requireCoworkFullVmSandbox` is removed under both Claude Desktop migration options, moving everyone to Claude Enterprise or letting users switch, unless the organization needs tasks to run only in the VM sandbox. `allowedWorkspaceFolders` needs its folder list checked before it is kept or copied from a bootstrap server. Keys that the migration steps don't call out stay in place. `isDesktopExtensionEnabled` matters too: in Claude Enterprise, the desktop extensions feature is on unless that key is set to `false`.